**The 64 MiB frame ceiling in Inference hooks**

A frame, meaning any request that Inference hooks sends to an AI security server, is capped at 64 MiB whatever its kind, and it arrives uncompressed. The cap matters for **Send file content**, part of the beta file checks in Claude Enterprise. An Owner should enable it only after one of two things is true: the server accepts bodies up to 64 MiB, or an Owner has lowered **Largest file size (MB)** enough that file frames fit what the server takes. That second step leaves prompt frames, which carry transcripts, as large as before.